# Version checklist for Claude Code launch scripts

Aliases and scripts that call the Claude Code CLI can depend on the installed version. Go through these items before sharing a script. `claude update` moves an installation to the latest version.

- [ ] **Replace `--enable-auto-mode`.** The flag was removed in v2.1.111. Auto mode, one of the permission modes, is part of the `Shift+Tab` cycle by default now. A script that should begin in it uses `claude --permission-mode auto`.
- [ ] **Require v2.1.203 or later for `--effort ultracode`.** This value of the effort flag asks for `xhigh` effort with ultracode turned on. Available effort levels also depend on the model.
- [ ] **Require v2.1.224 or later for `--environment`.** The flag creates a new cloud session on a self-hosted environment, identified by an ID that starts with `ccpool_`, and it rejects some flag combinations.
- [ ] **Require v2.1.328 or later for `--correlation-id <id>`.** It accompanies `--environment`, and the `spawn-runner` hook reads the ID from `CLAUDE_RUNNER_CORRELATION_ID`.

A command that uses several of these flags needs the highest version among them. The following line needs v2.1.328 even though `--environment` alone would work earlier, and the hook receives `build-4821`:

```bash
claude -p "Run the build" --environment ccpool_abc123 --correlation-id build-4821
```